A dental-supply wholesaler is rolling out a new company standard for encryption key policies, and the engineer behind its Claude reorder assistant gets a pull request that touches every key in AWS. One of those keys protects the Amazon S3 bucket used for customer-owned storage, the part of Enterprise Frontier Safeguards (EFS, in beta) on Claude Platform that keeps a workspace's Sealed Safety Data in the company's own cloud account.

That key should be excluded from the rollout. Once the bucket and its IAM roles exist, four things stay as they were created: the bucket, its bucket policy, the policy of its KMS key, and the roles. Setting `ReviewExpiryDays` is the one permitted change. Anthropic's checks fail if they find anything else altered, so the engineer removes this key from the pull request before merging it.